`view`, `export_view`, `anonymous_export_view`, `styled_view` and `editor` are Confluence Cloud's read-only body formats, as listed in the confluence-api skill of Anthropic's claude-tag-plugins repository. `view` is rendered HTML with macros expanded and relative URLs, and the skill's reference calls it "Best for reading." `export_view` is like `view` but with absolute URLs. `anonymous_export_view` is the export view as an anonymous user sees it, and `styled_view` adds inline styles. `editor` is the internal editor format, which the reference says to avoid.